The app's own code path, everything between an input arriving and Claude being called, is what an eval of a Claude-powered app has to exercise. It includes retry logic, tool wiring and context assembly. A runner that copies the system prompt and model string and makes its own Claude API call skips all of that code. The claude-api skill's build-eval workflow rules this out and has the runner invoke the app itself, for example through its real entry point.